**On-call runbook: an `anthropic_beta_deployment` shows `paused`**

This runbook covers Claude Managed Agents deployments managed with the Anthropic Terraform provider. The resource isn't among those available on Claude Platform on AWS or Claude Managed Agents on Amazon Bedrock.

1. **Read the reason.** The read-only `status` attribute shows `paused`, and `paused_reason` explains it. The API pauses a deployment when a run fails in a way that a retry won't fix, for example because its environment or vault was archived or deleted.
2. **Run `terraform plan`.** When an object was deleted or archived outside Terraform, the plan warns that it is gone and proposes to create it again. For service accounts, workspace service accounts, and federation resources, a federation profile or login that lacks the `org:admin` scope gets an error in place of the warning.
3. **Fix the cause, then unpause the deployment yourself.** Terraform doesn't resume it.
4. **Confirm the agent version.** If your fix changed the agent, check the deployment's `agent` argument. This form moves the deployment to the new version in the same apply:

   ```hcl
   agent = { agent = {
     id      = anthropic_beta_agent.reporter.id
     version = anthropic_beta_agent.reporter.version
   } }
   ```

   With `version` omitted, the deployment keeps running the version it already had.
5. **Look for archived memory stores.** If the same cleanup archived a memory store, Terraform no longer manages it. A later `terraform destroy` succeeds, yet the store and any documents in it remain. List stores with `include_archived` to get the ID, and delete the store through the API if you want it gone.